**I copied the standard Claude API delete command for skill versions and want to point it at Microsoft Foundry. Is swapping the hostname enough?**

Three things change: the host, the path prefix and the authentication header. On Microsoft Foundry, the host is built from your Foundry resource name, the path starts with `/anthropic`, and the key goes in an `api-key` header in place of `Authorization: Bearer`. The beta Delete Skill Version request becomes:

```bash
curl https://$ANTHROPIC_FOUNDRY_RESOURCE.services.ai.azure.com/anthropic/v1/skills/$SKILL_ID/versions/$VERSION \
    -X DELETE \
    -H 'anthropic-version: 2026-10-21' \
    -H "api-key: $ANTHROPIC_FOUNDRY_API_KEY"
```

Set `ANTHROPIC_FOUNDRY_RESOURCE` and `ANTHROPIC_FOUNDRY_API_KEY` along with `SKILL_ID` and `VERSION`. The DELETE method and the `anthropic-version: 2026-10-21` header match the direct Claude API call.